**Questions and answers on the front matter of the clinical-trial-protocol skill's template**

These answers concern `FDA-Clinical-Protocol-Template.md`, the clinical trial protocol template kept in the `assets` folder of the clinical-trial-protocol skill in Anthropic's anthropics/healthcare repository.

*What makes a good protocol title?*
According to the template, "Brevity with specificity and neutrality is the goal." The title should be memorable, administrative support staff should be able to recognize it, and it should differ enough from other protocol titles to prevent confusion.

*Must the full title be repeated everywhere?*
No. A short title, for example an abbreviation that refers to the study title, can be included on the title page and then used throughout the document in place of the full one.

*Does a sponsor have to be a company?*
No. The template defines a sponsor by its role: it takes responsibility for a clinical investigation and initiates it. An individual qualifies, as does a pharmaceutical or medical device company, a governmental agency, an academic institution, a private organization or another organization.

*Where are differences from the last version listed?*
They go in the "Summary of Changes from Previous Version" table, which follows the version number and date on the title page. Its three columns are Affected Section(s), Summary of Revisions Made, and Rationale.

*What does the table of contents list first?*
A Statement of Compliance comes first. Sections 1 to 3 are Protocol Summary, Introduction, and Objectives and Endpoints. Sections 4 to 6 are Study Design, Study Population and Study Intervention. Section 7 is Study Intervention Discontinuation and Participant Discontinuation/Withdrawal, Section 8 is Study Assessments and Procedures, and Section 9 is Statistical Considerations.